A logistics company runs its dispatch software on Azure, and its architect wants to add Claude for summarizing driver reports. While filling in the design review, she reaches a question she can't answer: is there only one way the model gets hosted when it is called through Microsoft's AI service, or is there a choice to record?

There is a choice. Claude in Microsoft Foundry has two hosting options, named Hosted on Azure and Hosted on Anthropic. Her review should state which of the two the dispatch tool's deployment uses. Some data handling rules hold for both: legacy zero data retention (Legacy ZDR), for example, is available to eligible customers under either one. Others depend on the option. HIPAA readiness, the arrangement for protected health information, calls for an additional Business Associate Agreement with Microsoft when the deployment is hosted on Azure.